**`OutputConfig::with(format: JSONOutputFormat::with(schema: ...))` in PHP**

This nested expression is how the Claude PHP SDK attaches a raw JSON schema to a request. The inner call takes the schema as an ordinary associative array, the outer call wraps the resulting format, and the whole value goes to `outputConfig:`. It enables structured outputs, so Claude's response follows the schema. Both classes belong to the `Anthropic\Messages` namespace.

```php
use Anthropic\Messages\OutputConfig;
use Anthropic\Messages\JSONOutputFormat;

$message = $client->messages->create(
    maxTokens: 1024,
    messages: [['role' => 'user', 'content' => 'Extract the city: the order ships to Lisbon.']],
    model: 'claude-opus-5-6',
    outputConfig: OutputConfig::with(format: JSONOutputFormat::with(schema: [
        'type' => 'object',
        'properties' => ['city' => ['type' => 'string']],
        'required' => ['city'],
        'additionalProperties' => false,
    ])),
);
```